After inheriting a sprawling payments service, a backend lead faces two chores. One is searching the entire service for bugs, and the other is a migration that would edit several hundred files. He doubts that a single AI agent could finish either in one go and wonders what tool fits work of this size.

Dynamic workflows in Claude Code are aimed at this category: jobs too big for one agent in one pass. Anthropic's May 28, 2026 changelog entry names two examples that match his list, "a bug hunt across a whole service, or a migration that touches hundreds of files." For such jobs, Claude Code can write an orchestration script and run tens to hundreds of subagents in parallel in a single session. The feature was announced as a research preview on Max, Team, and Enterprise plans.